Viewing a Claude agent session as a trace, with a span (one recorded step) for each agent turn, narrows the platform choice to three. Claude Models on Google Cloud (Anthropic managed), Claude Platform on AWS and the Claude API are where OpenTelemetry tracing of Managed Agents is listed, on every model. Amazon Bedrock, Amazon Bedrock (bedrock-runtime), Claude Models on Google Cloud (Google managed) and Microsoft Foundry have no such listing.